A plain-language question has to be split up and translated for each connected company tool before a cross-tool search can run. The wording may be ambiguous, and some of the tools may be unavailable, which calls for a graceful fallback. In the Enterprise Search plugin from Anthropic's knowledge-work-plugins repository, the skill that covers decomposition, per-source translation, ambiguity and fallback is called Search Strategy.